**Questions and answers: revenue as the anchor of a dcf-model forecast**

*What is the dcf-model skill?*
It is a set of instructions for Claude on building discounted cash flow models, included in the model-builder plugin of Anthropic's financial-services repository.

*What history does it examine?*
It covers 3-5 years. Claude documents compound annual revenue growth and its drivers; gross, EBIT (earnings before interest and taxes) and free cash flow margins; depreciation and amortization (D&A) and capital expenditure (CapEx) as % of revenue; net working capital changes as % of revenue growth; and trends in return on invested capital and return on equity. Last-twelve-months (LTM) metrics go into summary tables.

*Where does the forecast begin?*
The base is the latest actual revenue, LTM or most recent fiscal year. Each year equals the prior year times (1 + growth rate). The model displays dollar amounts alongside growth, calculated as that year's revenue divided by the prior year's, minus 1.

*Can operating expenses be set against gross profit?*
No. All percentages rest on revenue and should fall as revenue scales, reflecting operating leverage. Sales & Marketing, Research & Development and General & Administrative remain separate lines, and gross profit minus their total gives EBIT.

*How does EBIT become cash flow?*
Taxes, computed as EBIT × tax rate, are subtracted to reach NOPAT (Net Operating Profit After Tax). Non-cash D&A, as % of revenue, is added back. CapEx, typically 4-8% of revenue, and the change in net working capital are subtracted, leaving unlevered free cash flow.

*What makes up CapEx?*
Maintenance spending of about 2-3% of revenue sustains current operations, and growth spending of an additional 2-5% supports expansion. The total should match the company's growth strategy.